**Letting Claude read the public web without opening it to commands**

Chats and tasks in Claude Desktop on 3P (third-party deployments) can be allowed to fetch public pages while the opening applies to web fetch alone. Private addresses are turned down, although a proxy, where present, can make that decision. Web fetch in Code is not bound by the list. Terminal Claude Code and older app versions read such a list as empty or unset. If it has no plain entry, add `none.invalid` so that everything else does not count as unset. The entry belongs in `allowedEgressHosts`:

```json
[{"host": "*", "tools": ["WebFetch"]}]
```